Where do the on/off switches for remote actions belong? The developer of a food-truck locator first looks for them next to the server's URL and token, finds none, and then copies a settings object from another project that still refers to that project's server.

The MCP connector, a beta Messages API feature for remote Model Context Protocol (MCP) servers, splits the job in two. Connection details sit in `mcp_servers`. Choosing and configuring tools is done by an MCPToolset, an object of type `mcp_toolset` placed in the `tools` array. The two are joined by name:

```python
mcp_servers=[
    {
        "type": "url",
        "url": "https://example-server.modelcontextprotocol.io/sse",
        "name": "example-mcp",
    }
],
tools=[{"type": "mcp_toolset", "mcp_server_name": "example-mcp"}],
```

These Python SDK arguments go to `client.beta.messages.create` along with an MCP beta header such as `mcp-client-2025-11-20`. The API enforces the match, so the copied object's `mcp_server_name` must be changed to a `name` defined in `mcp_servers`.